Signing in to an MCP server from the panel in an SSH, WSL or container window now comes with a field where the redirect URL can be pasted. Users can also sign in to the Console without an API key being created. Suggested next prompts, accepted with Tab, show up wherever the terminal shows them, unless `promptSuggestionEnabled: false` is set in Claude Code's settings.json. All three features were added to the VS Code extension in Claude Code 2.1.325.